# Runbook: check a Claude Enterprise MCP tunnel release before an upgrade

Follow these steps before every install or upgrade of the MCP tunnel stack on Kubernetes. Anthropic's release workflow signs the Helm chart and the two images, `tunnel-gateway` (the proxy) and `tunnel-client`. Helm, Argo CD, and Docker never look at those signatures, so the check is yours.

1. Open the MCP tunnel releases page and note the chart version and the three digests, each beginning with `sha256:`. Don't read them from the registry: an older signed release passes the signature check too. The same page publishes a new `--certificate-identity-regexp` value if the signing identity changes.
2. If you built images for a forward proxy on a different release, build them again on the release that you are verifying.
3. Replace the placeholders with your digests, then run this in bash or zsh with cosign 3 or later. It checks both signatures and provenance.

```bash
(
  set -- \
    --certificate-identity-regexp '^https://github\.com/anthropics/(mcp-gateway|tunnel)/\.github/workflows/publish\.yml@refs/heads/main$' \
    --certificate-oidc-issuer https://token.actions.githubusercontent.com
  for REF in \
    us-docker.pkg.dev/anthropic-public-registry/charts/tunnel@<chart-digest> \
    us-docker.pkg.dev/anthropic-public-registry/images/tunnel-gateway@<gateway-digest> \
    us-docker.pkg.dev/anthropic-public-registry/images/tunnel-client@<client-digest>
  do
    cosign verify "$@" "$REF" > /dev/null &&
      cosign verify-attestation --type slsaprovenance1 "$@" "$REF" > /dev/null &&
      echo "Verified $REF" || exit 1
  done
)
```

4. Count the lines that start with `Verified`. Three lines mean that you can deploy by these digests, and that you can copy the release to a private registry if you use one. With fewer than three, don't deploy the release; look up the fix under "Verification fails".